**Q: New here. How do I decide what belongs in an agent's `system` field versus a user message in Claude Managed Agents?**

Ask whether the text describes the agent or the job. The `system` field is the agent's system prompt, and it defines behavior and persona. A line such as "You are a helpful coding agent." belongs there. User messages are a separate thing, and they should describe the work to be done, for example a request to fix a failing test. Since an agent in Claude Managed Agents (beta) is a configuration reused across many sessions, `system` carries the identity that stays constant, while each piece of work arrives through user messages.